**Plugins and skills in Claude for Legal**

A Claude for Legal plugin is a self-contained practice-area bundle in `<plugin>/`, made of skills, agents, hooks and a template practice profile. Its skills live at `<plugin>/skills/<skill>/SKILL.md`. They hold domain expertise, conventions and step-by-step methods that Claude draws on automatically when relevant, and they can also be triggered explicitly as slash actions:

```
/commercial-legal:review
/privacy-legal:dsar-response
/litigation-legal:claim-chart
```

According to the README, everything in the repository is markdown and JSON, with no build step.